Each month a credit supervisor at a furniture maker reads a report of overdue customer balances printed from the accounting system and judges how much to reserve. The compliance coordinator cannot decide whether this counts as a person's check or the computer's.

The audit-support skill in Anthropic's finance plugin has a category for it: the IT-dependent manual control. It is a manual control that relies on the completeness and accuracy of system-generated information. A person performs the review, but the review rests on data that the system produced.

Supervisor review of a system-generated aging report to assess reserves is one of the skill's four examples. The others are management review of a system-generated exception report, reconciliation using system-generated trial balance data, and approval of transactions identified by a system-generated workflow. The coordinator records the monthly review under this type in the SOX 404 workpaper.